**Is OpenTelemetry in the Anthropic SDK still beta, and does it work on Microsoft Foundry?**

*A colleague told me it's experimental and first-party only. We call Claude through Foundry today and may add Google Cloud.*

Your colleague is wrong on both counts. OpenTelemetry tracing with the Anthropic SDK has stable status, and it's stable on each of these platforms:

- Claude API
- Amazon Bedrock
- Amazon Bedrock (bedrock-runtime)
- Claude Platform on AWS
- Claude Models on Google Cloud (Anthropic managed)
- Claude Models on Google Cloud (Google managed)
- Microsoft Foundry

Your current Foundry setup is covered, and so is Google Cloud, whether you pick the Anthropic managed or the Google managed option there.